Home mechanics chat with Sofia's car repair app across long troubleshooting sessions. She has a ticket that reads only "do something when Claude declines" and needs to break it into tasks.

Handling a refusal in your own code on the Claude API comes down to three steps.

1. **Detect.** A declined request returns `stop_reason: "refusal"`.
2. **Resend.** Send the same request to a second model, for example `claude-sonnet-5-5` after `claude-haiku-5-5`. Skip this when `stop_details.category` is `reasoning_extraction`, which calls for a different prompt.
3. **Stay.** Keep the conversation on the second model. Read `response.model`, store it with the session, and use it for later turns.

Sofia's app runs on Claude Haiku 5.5, which has no server-side fallback, so all three steps are hers to write. She adds a fourth ticket for the message that her app shows when both models decline.